**Reaching AWS, Google Cloud, Azure and Oracle hosts from a Claude Code cloud session**

Requests to hosts matching `*.amazonaws.com`, `*.api.aws`, `*.googleapis.com`, `*.microsoftonline.com` or `*.r2.cloudflarestorage.com` are allowed from a Claude Code cloud session in a new environment. Named hosts such as cloud.google.com, azure.com, dev.azure.com, packages.microsoft.com, oracle.com and java.com are allowed as well. They form part of the default allowed domains, active when network access is **Limited** and the **Allow package managers** checkbox is checked. With the unified HIPAA configuration applied, the reachable domains should be checked in that configuration's rules.